Ampolletta, a GLP Labs plugin for keeping Claude's usage limits in view, carries the developer tier Verified on its Claude marketplace listing. The marketplace explains the label this way: "Verified plugins come from developers whose identity Anthropic has verified." For Ampolletta, the tier therefore means that Anthropic has verified the identity of its developer.